Volunteers at a rowing club maintain a small C# program that turns race results into newsletter paragraphs with Claude. To see what the program is doing, one of them has typed print statements before and after each request, and they keep getting out of step with the code.

The Anthropic C# SDK produces OpenTelemetry spans, a timed record per traced operation, and a few lines send each one to the terminal. Build a tracer provider that subscribes to the SDK's source and attaches the console exporter, then create the client with no special settings:

```csharp
using Anthropic;
using OpenTelemetry;
using OpenTelemetry.Trace;

using var tracerProvider = Sdk.CreateTracerProviderBuilder()
    .AddSource("com.anthropic.sdk.csharp*")
    .AddConsoleExporter()
    .Build();

AnthropicClient client = new();
```

The provider must be registered ahead of the first call that the volunteers want traced. With it in place, the hand-written print statements can be deleted.